Two familiar ways of dictating a reply are closed on Claude Fable 5.2 and Claude Mythos 5.2. Writing the first words of the assistant turn yourself, known as prefill, ends in a 400 error. So does compelling a tool call with `{type: "any"}` or `{type: "tool", name: "..."}`. For tools, that leaves `{type: "none"}` and the default, `{type: "auto"}`, as the supported tool choice values. For shaping what the model writes, state the requirement as an instruction in the system prompt.